**Chat or schedule: the problem behind Claude's scheduled tasks**

Some work fails because it relies on memory. Anthropic makes this argument on its page for "Scheduled tasks: hand Claude the work you repeat every week", a webinar with its partner Andela scheduled for Dec 22, 2026. In the page's words, "Weekly updates get skipped and urgent emails get missed when they depend on someone remembering." The remedy Anthropic presents is the scheduled task, in which Claude runs a piece of recurring work on a schedule and handles it while the user is away.

Handing work over in this way raises two questions, and the webinar's agenda gives each its own topic.

The first question concerns mechanics. Under the heading "How scheduled tasks work", the session covers what happens each time a task runs. It also explains why everything a task needs belongs in the instructions that the user writes for it.

Selection is the second question. The agenda separates work to hand off to a scheduled task from work to keep in a chat with Claude. Under the heading "What's worth scheduling", the webinar offers four quick questions that tell a user which of the two a given piece of work calls for. The event page announces these four questions without listing them.